An application that reaches Claude through Amazon may need to trim old tool results from a long agent run, or to clear thinking blocks left by earlier turns. All three Amazon routes allow this in beta with the Messages API. Those routes are Claude Platform on AWS, Amazon Bedrock, and the separately listed Amazon Bedrock (bedrock-runtime). The name of the feature that does the trimming is context editing, and none of the three offers it outside of beta.